A developer at a staffing company has an onboarding tool whose configuration file refers to a Claude role by its label, "Project Editor". A reviewer asks what happens if that label is ever reworded.

The lookup would stop matching. In the beta List RBAC Roles endpoint of the Claude API (`GET /v1/organizations/rbac_roles`, for Claude Enterprise organizations only), the label is the `display_name` of the role-based access control role. For a built-in role, meaning one that Anthropic provisions, `display_name` is Anthropic's name for the access that the role grants, and Anthropic may change it. A lasting reference to a role should store the role's `id`:

```json
"id": "rbac_role_016J8xVtKpDq3Wy9ZmN2hR4s",
"display_name": "Project Editor"
```

She puts `rbac_role_016J8xVtKpDq3Wy9ZmN2hR4s` in the configuration file and uses `display_name` only as text to show on screen.